The investment-banking vertical plugin in Claude for Financial Services (anthropics/financial-services) adds deal materials and execution support: CIMs (Confidential Information Memorandums), teasers, process letters, buyer lists, merger models and deal tracking. A second vertical, equity-research, adds earnings notes, initiations, model updates, and tracking of theses and catalysts. Both are add-ons that users install for the workflows they need, starting from the core financial-analysis plugin.